Inside a semiconductor firm, models go by house names: the company gateway knows `corp-claude-opus` and `corp-claude-sonnet`. It otherwise accepts the same requests as the Claude API. A developer wants a datasheet-summarizing agent on a self-hosted Claude Managed Agents server to use the gateway while its definition keeps naming `claude-opus-5-6`.

A gateway with its own model IDs calls for the `gateway` provider with `format: anthropic-messages`:

```yaml
inference:
  provider: gateway
  gateway:
    url: "https://llm-gateway.example.com/v1/messages"
    format: anthropic-messages
    model_map:
      claude-opus-5-6: "corp-claude-opus"
      claude-sonnet-5: "corp-claude-sonnet"
```

In this format, `inference.gateway.url` is the whole URL of the gateway's Messages route. It has no `{model}` placeholder, unlike the URLs for `bedrock-invoke` and `vertex-raw-predict`. The `model_map` setting turns each Claude API ID into the house name, with every value quoted, and the server refuses any model that is missing from it.